**Q: My guess is that the handoff contracts in Claude for Manufacturing were written before the skills on either side of them. Is that right?**

Yes. A handoff contract is a file in `shared/contracts/` that defines the data one skill emits and another consumes. The plugin's contracts README states that all twelve skills are now built and that both sides of every listed contract exist, but that each contract was still written first, on purpose. Its reasoning is that "defining a handoff after both sides are built means one of them is wrong." The same order applies to additions: when a skill's structured output becomes another skill's declared input, the README says to write the new contract before either side.